**Q: SSH target is a Windows box. Claude Desktop on 3P, Claude Platform on AWS. Which auth method for Code sessions?**

Use an API key or a helper script, meaning a script on each device that prints the key. Signing in to AWS on the remote host, which Claude Desktop 20.12914.0 or later offers with AWS sign-in or an AWS profile, is for macOS and Linux hosts.

Be aware that without a launcher, Claude Desktop hands the key to the SSH host, where the same user account or a root user can obtain it. A helper script that prints a short-term key is the better choice, and `sshHostAllowlist` should contain only hosts you trust.